Claude Haiku 4.5 has the computer use tool, Claude's screenshot, mouse and keyboard control of a desktop, in beta on every listed platform. Those are the Claude API, both Google Cloud offerings, both Microsoft Foundry hosting options, Amazon Bedrock, Amazon Bedrock (bedrock-runtime) and Claude Platform on AWS. It requires the `computer-use-2025-01-24` beta header, and its tool version is `computer_20250124`. On Microsoft Foundry (hosted on Azure), Haiku 4.5 is the only beta model for computer use. With the TypeScript SDK's beta namespace, pass:

```typescript
betas: ["computer-use-2025-01-24"]
```